To seem fast, a developer's upload endpoint replies with success as soon as a file from Claude starts arriving, and attaches a compressed JSON receipt. Meanwhile abandoned partial files pile up.

Claude's file transfers, which use the experimental MCP extension `io.modelcontextprotocol/files`, expect different behavior from an upload target, the URL where Anthropic's servers send a file's bytes. The target responds with a `2xx` status only after the whole file is stored, and sends that response uncompressed. Claude ignores the response body, so the receipt serves no purpose. Any other status fails the upload.

After a failed upload, the MCP server receives no second tool call, so nothing prompts it to clean up. The developer adds a job that deletes staged bytes after `requestState`, the string that links the two calls, expires. Breaking changes to the extension are expected.